**How many federation issuers come back per page**

Twenty results per page is the default when you list your organization's federation issuers through the Claude API. A caller can choose any page size from 1 up to 100, and 100 is the ceiling for a single page. The setting that changes the page size is the optional `limit` query parameter on the beta List Federation Issuers endpoint, `GET /v1/organizations/federation_issuers`. For example, `limit=50` requests pages of 50 issuers.